**Briefing: the List Effective Spend Limits endpoint in the Claude API**

List Effective Spend Limits is an endpoint in Anthropic's Claude API. An endpoint is an HTTP method paired with a path, and for this one the pair is:

```
GET /v1/organizations/spend_limits/effective
```

The API reference describes its job in one sentence: "List each member's effective spend limit and period-to-date spend." The listing is organized by member of the organization, and it reports two things about each one. The first is the member's effective spend limit. The second is the member's period-to-date spend, meaning the amount that member has spent so far in the period.

Documentation for the endpoint sits in the beta organization section of the API reference on platform.claude.com. The page is titled "Effective" and is filed under `spend_limits`, at this address:

```
https://platform.claude.com/docs/en/api/beta/organization/spend_limits/effective
```

The documentation address and the request path differ in two details. The documentation address contains `beta` and the singular `organization`. The request path begins with `/v1`, uses the plural `organizations`, and has no `beta` segment. Both end in `spend_limits/effective`.